**`external_key_id` on Claude Platform on AWS**

On Claude Platform on AWS, the `external_key_id` parameter of the beta Update Workspace method (`POST /v1/organizations/workspaces/{workspace_id}`) takes the key's ARN when the customer-managed encryption key (CMEK) is an AWS KMS key. The organization's own key must be a single-Region key located in the same Region as the Workspace. If that key is outside the Workspace's AWS account, the only way to attach it is to update an active Workspace. The field is write-once.

```json
{ "external_key_id": "<AWS KMS key ARN>" }
```